claude-for-financial-advisors is a vertical plugin in Anthropic's anthropics/financial-services repository built around advisor workflows. It covers meeting prep and follow-up, compliance pre-check, prospect intake, rebalance review, and briefs on alts (alternative investments) and estates. The plugin runs on live data drawn from the advisor's own CRM, portfolio, planning and estate platforms.